**Claude Code: "max_tokens must be greater than thinking.budget_tokens". Meaning?**

Your extended thinking budget is larger than the maximum response length, so nothing is left over for the actual answer. The API rejects the request, and Claude Code shows:

```text
API Error: 400 ... max_tokens must be greater than thinking.budget_tokens
```

Fix it by raising the `CLAUDE_CODE_MAX_OUTPUT_TOKENS` environment variable to a value above the thinking budget. The message uses the API's names, `max_tokens` for the response limit and `thinking.budget_tokens` for the thinking budget, but in Claude Code the setting you change is that environment variable. The related variable for the thinking budget is `MAX_THINKING_TOKENS`.